**Code review: assuming `retries_exhausted` means that no scripts remain**

The Python helper below tracks a thread in a Claude Managed Agents session with async tools (beta, header `managed-agents-2026-04-01`), where the agent's scripts make tool calls and some calls wait for the application's answer. All names in it are the application's own, apart from the two idle reasons.

```python
def on_idle(reason, state):
    if reason == "retries_exhausted":
        state.open_scripts = 0
    elif reason == "requires_action":
        state.last_input_read = True
```

**First branch.** This assumption fails in one case. An `exhausted` error (a `session.error` whose `retry_status` type is `exhausted`) from outside a model request can come as the thread starts to run again. If that happens after the last waiting call was answered, or after the server resumed its work on a `running` thread, the idle reason is `retries_exhausted` while scripts are still open.

Those scripts won't carry on, though. The server ends all of them when the thread next runs, and a script that waits on the application gets no exemption. The helper should mark them as open and due to end.

**Second branch.** A `requires_action` event doesn't prove that the last input was consumed. When the same error strikes a thread at `requires_action` that still has a waiting call, the reason repeats and the scripts stay open. The message or answer just sent sits unread until the thread's next input. Setting `last_input_read` from the idle reason alone records the wrong state.